**Returning to a background session in Claude Code**

A session launched in the background, whether through `claude --bg` or agent view, became reachable from the same list as interactive sessions on May 19, 2026. Claude Code 2.1.144 marked such entries with `bg`, and the command that shows the list is `/resume`. From that version on, switching models with `/model` in one session stopped affecting others on resume, since each resumed session stayed on its own earlier model.